**Decision guide: does a check belong in the Anthropic SDK for Ruby?**

REVIEW.md in anthropics/anthropic-sdk-ruby settles how reviewers treat validation and runtime checks. These questions apply it to a pull request.

**1. Does the code repeat validation that the API does?** A client-side copy of the API's validation is reported as Important.

**2. Does it alter the caller's request?** Code that validates, reorders, defaults or drops part of a request the caller built is also Important.

**3. Is it a new runtime check that the code could go on without?** Two kinds count as Important: a check of an API response, including a model's tool input, and a type check of input that the caller's types cover, even in a language that doesn't enforce types. A clearer error for a value that would fail anyway does not justify the check, and neither does being more idiomatic or more robust.

**4. Does the new check fall outside that rule?** Four cases do:
- a null check on an optional value
- a value that decides a security or permission question
- a tool runner parsing a model's tool input into the tool's declared type
- reading into an error body that may not be an object, where that read would otherwise throw, though the fields it reads still pass through as-is

**5. Is the concern that a check is absent?** A missing check of an API response, a missing type check of input the caller's types cover, and missing client-side validation go unreported, and the reviewer doesn't suggest one as an idiom or for robustness. Only two exceptions apply here: the security or permission value, and the error-body read described above, with its fields still passed through as-is.